Proportional rule extraction is a feature of version 1.0.0 of the code-modernization plugin for Claude Code, which extracts business rules from legacy code. It has two parts. When the same rule turns up in several files, the copies are folded into one rule. The overall number of rules also follows the size of the code being examined.